**Q: When a customer finally answers the questions we sent about an RFQ, I assume the customer-inquiry-intake skill logs that reply as a fresh inquiry?**

No, the reply revises the inquiry that already exists. In the customer-inquiry-intake skill of the Claude for Manufacturing plugin (anthropics/claude-plugins-official), a customer's answer counts as new source material. It re-enters at step 2, extraction, and is extracted like any other input, with its own source reference. The gaps register then shrinks, and step 6 re-scores the bid/no-bid recommendation on the fuller picture. This is the same mechanism the skill uses when a customer sends a revised RFQ (request for quote), so one job never splits into duplicate inquiries.